**The idea-generation skill: purpose and structure**

Anthropic's GitHub repository anthropics/financial-services contains reference agents, skills and data connectors for financial-services work. Its market-researcher agent plugin includes a skill named idea-generation, defined in `plugins/agent-plugins/market-researcher/skills/idea-generation/SKILL.md`. The skill's job is systematic stock screening and investment idea sourcing. It draws on three methods together: quantitative screens (filters applied to company data), thematic research and pattern recognition. The aim is to surface new ideas on both the long side, where an investor gains if a stock rises, and the short side, where an investor gains if it falls.

Three situations call for the skill: looking for new ideas, running screens and conducting thematic sweeps. Its description lists seven trigger phrases: "idea generation", "stock screen", "find ideas", "what looks interesting", "screen for", "new ideas" and "pitch me something".

Once invoked, the skill moves through five steps in order:

1. Define the search criteria.
2. Run quantitative screens.
3. Carry out a thematic sweep.
4. Present each idea.
5. Deliver the output.

The fifth step produces four items. The first is a shortlist of 5-10 ideas, each with a one-page summary. The second is a written record of the screening criteria and methodology. The third is a table that compares all of the ideas, and the last is a prioritized list showing which ideas to research first.

The repository's README states that nothing in it constitutes investment, legal, tax or accounting advice. Its agents draft analyst work product for review by a qualified professional and do not make investment recommendations.